**Worked example: reviewing contractor document access with CLUE**

Anthropic's security team demonstrated its CLUE platform (Claude Looks Up Evidence) on a common data governance scenario. CLUE is a detection and response platform in which Claude works with Anthropic's internal systems through tools.

**The question.** Had three contractors accessed any documents they shouldn't have over the past two months?

**The manual route.** According to Jackie Bow, technical lead of Anthropic's Detection Platform Engineering team, an investigation of this type would typically take at least half a day. An analyst would query access logs, cross-reference permissions and review document classifications.

**The CLUE route.**

1. Claude read the request.
2. It formulated a plan.
3. It generated verbose queries that abstracted the technical complexity.
4. Within minutes it produced a summary and recommendations, with full transparency into every query that was run.

**The mechanism for log investigations.** With CLUE Investigate, analysts ask about any security-critical log in natural language and Claude executes the SQL queries needed to answer. The tool works as an agentic loop: an orchestrator directs sub-agents, the sub-agents run their queries in parallel and gather findings, and the results are synthesized into an investigation summary. Bow holds that Claude writes precise queries much better than humans do.

**Typical scale.** Anthropic reported that a CLUE session averages 25 tool calls and nearly 11 queries across investigations. Each of those tool calls would otherwise require opening a separate console or switching to another interface, and Anthropic says the total is far beyond what an analyst could reasonably run by hand, with higher precision. Correlation work that would take hours manually finishes in three to four minutes.